While an agent renders map tiles for a hiking-trail app, the cartographer wants to ask it about a mislabeled summit. A separate command is also waiting for her sign-off, and she doesn't want everything else frozen until she gets to it.

Async tools in Claude Managed Agents address both concerns, and the general recommendation is to turn them on. With async tools, the agent carries on working and replies to messages while its tool calls are still running, so the summit question need not wait for the render. An approval that is pending holds only its own call, which leaves the agent free to continue other work.

The trade-off is cost: async tools can add to it. They can be turned off, and there are cases where leaving them off is the better choice.